A language-tutoring company runs one deployment through an Anthropic-operated platform and another through a partner-operated platform. An old configuration file names Claude Sonnet 4.5 for both, chosen because that model keeps track of its remaining conversation space. A new engineer asks whether that choice still holds everywhere.

The answer differs by platform. On Anthropic-operated platforms, Claude Sonnet 4.5 is retired, so that deployment needs another model. Anthropic's model deprecations page gives the retirement date and the recommended replacement. Partner-operated platforms decide their own retirement schedules, so the engineer must check that partner's timeline separately.

The space-tracking behavior, called context awareness, affects the replacement choice. Claude Haiku 4.5 is the only other model that has it. To give a model an explicit budget, the company can use task budgets, a beta feature, on a model that supports them.